A user profile on a flagged message changes who can read that message through the Safety Cases API (beta) on Claude Platform. The result depends on the credential. With an access token, the read returns a 404 error. Some Enterprise Admin API keys are able to read the message, though not every such key can, and only in some organizations.